Every ten minutes, a sync job written by Lucía downloads an agent's style guide from Amazon Bedrock and compares it line by line with a local copy. The document rarely changes, so most of those downloads are wasted.

The Claude API's memory object offers a lighter check. A `BetaManagedAgentsMemory` is a text document at a path inside a memory store. With `view=basic` its `content` is `null`, but `content_size_bytes` and `content_sha256` are always set. Those two fields reveal a change without fetching the text.

Lucía can poll Retrieve a Memory like this:

```
GET /anthropic/v1/memory_stores/{memory_store_id}/memories/{memory_id}?view=basic
```

She compares `content_sha256` with the value from the last run. Only when it differs does she repeat the call without `view`, since retrieve defaults to `full` and includes the text. The documented example sends `anthropic-beta: managed-agents-2026-04-01`.